An office assistant at a veterinary clinic needs an intake form filled in. The PDF has no fillable fields, and two odd-looking controls never appeared in the extracted layout, although everything else did. How should Claude divide the work?

The Hybrid Approach in FORMS.md, part of the pdf skill in Anthropic's anthropics/skills repository, sets an order. Claude uses Approach A, structure extraction, for every field detected in form_structure.json. It then converts the PDF to images:

`python scripts/convert_pdf_to_images.py <input.pdf> <images_dir/>`

For the missing fields it applies zoom refinement from Approach B, the visual estimation method. That means cropping a region around each rough estimate with ImageMagick and reading precise pixel positions from the crop:

```bash
magick <page_image> -crop <width>x<height>+<x>+<y> +repage <crop_output.png>
```